**Reviewing Claude's summary after a Claude Desktop cleanup**

The summary that Claude shows at the end of a file-organizing task in Claude Desktop includes a "Cleaned up" list, which records what was removed. The user should check the summary before calling the job done. One check is confirming that the list contains only real junk. Another is opening a file or two in the new folders to make sure they landed where the user would look for them. The depth of review should match the stakes: screenshots need only a skim, while a tax form or a contract deserves a closer look.